# Worked example: answering "show me sales by region" with an MCP App

A developer runs a Model Context Protocol (MCP) server with a tool that reports sales. Users keep asking "show me sales by region," and the text response lists numbers. The developer considers an MCP App, an interactive HTML interface that the server returns and the host renders in the chat.

**Step 1: classify the need.** MCP Apps fit five kinds of use case: exploring complex data, configuring with many options, viewing rich media, real-time monitoring and multi-step workflows. The sales question belongs to the first kind.

**Step 2: sketch the interaction.** In place of the list, the app renders an interactive map. A click on a region drills down into it, hovering reveals details, and a toggle switches between metrics. The user does all of this without writing additional prompts.

**Step 3: look for prior art.** The modelcontextprotocol/ext-apps GitHub repository contains ready-to-run examples, and three of its groups are close to this project.

| Group | Examples |
|---|---|
| 3D and visualization | `map-server` (CesiumJS globe), `threejs-server` (Three.js scenes), `shadertoy-server` (shader effects) |
| Data exploration | `cohort-heatmap-server`, `customer-segmentation-server`, `wiki-explorer-server` |
| Business applications | `scenario-modeler-server`, `budget-allocator-server` |

**Step 4: choose what to read first.** The developer opens `map-server` because the planned interface is geographic, and then turns to the three data exploration examples because the task is one of exploring data. The business application examples stay on the list for a later feature about budgets.